**I want live partial output from Claude Managed Agents, and to fetch those partial chunks from history later. Possible?**

Live previews are available, but later retrieval isn't. Claude Managed Agents (beta) offers event deltas, which are preview events that exist only on the stream. The server never writes them to the session's event history.

They are also opt-in. A stream connection, either session-level or per-thread, receives them only when it sets the `event_deltas` parameter. The name differs by client:

| Client | Parameter |
| --- | --- |
| curl | `event_deltas[]` |
| CLI | `--event-delta` |
| Java, PHP | `eventDeltas` |
| C#, Go | `EventDeltas` |

If no previews are arriving, check that the connection you are reading opted in.